An energy audit app shows building managers the output of calculations that Claude runs on their meter data. Its handler looks for one block type, and after another tool joins the request, the output panel is sometimes empty although code clearly ran.

In a Claude API response, output from the code execution tool (the sandboxed container where Claude runs code) can arrive in two block types. One is `bash_code_execution_tool_result`, the type that the app already handles. The other is `code_execution_tool_result`, which is possible when another tool in the same request lists code execution in its `allowed_callers`. `web_search_20260209` and later web search versions do so by default.

The handler should accept both types. For the second, it should also allow for an `encrypted_code_execution_result` inside the block, which has `encrypted_stdout` instead of `stdout`.